**My team basically lives in Slack all day, and I'd love to hand Claude a task right there in the thread and get on with something else. Is there an Anthropic product for that?**

Claude Tag fits that need. It is a way for teams to work with Claude inside Slack, and it is in beta on the Team and Enterprise plans.

Members tag @Claude in a Slack channel to delegate a task, then focus on other work while Claude handles it. Claude builds context from the channels it is in. It needs admin setup first: a Primary Owner or Owner grants Claude access to selected channels and connects it to the tools, data, and codebases they choose.